`title` and `citations` are optional fields on a `"document"` content block that references a Claude Files API file in a Messages API request. They can be added, with `"citations": {"enabled": True}` turning citations on, but the block works with `type` and `source` alone.

```python
{
    "type": "document",
    "source": {"type": "file", "file_id": uploaded.id},
    "title": "Q4 Report",           # optional
    "citations": {"enabled": True}  # optional
}
```

In this Python example, `uploaded` comes from `client.files.upload`, which needs SDK 0.124.0 or later and no beta header. The Files API is not available through Amazon Bedrock or Google Vertex AI.